Claude Platform on AWS tracks the first-party Claude API across a model's life. New models typically launch on it the same day they launch on the Claude API. Its deprecation and retirement dates come from the first-party lifecycle schedule. Context-window sizes, the per-model limits on how much a request can hold, are also identical on the two platforms.